**Thinking of retiring our OTLP collector now that we pull Claude sessions from the Compliance API. What would we give up?**

One loss is host and device metadata, such as terminal type and workspace paths. OpenTelemetry logging for Cowork and Claude Code includes it, and neither the local (users' machines) nor the remote (cloud) session endpoints of the Claude Enterprise Compliance API return it. The operating models differ too. OpenTelemetry data is pushed to your OTLP collector, so an admin configures an OTLP endpoint and content-capture settings, and you run the collector and storage. Compliance API sessions are hosted by Anthropic, and you pull them over HTTPS with your existing Compliance Access Key.